**PDF and question: one message or two?**

*Sorry if this is basic! I've got a product manual as a PDF and want Claude to summarize it from my C# app. Does the file go in its own message with my instruction in a second one, or do they travel together somehow?*

Put them side by side in a single user message. In the Claude C# SDK, a `UserMessageParam`'s `Content` can be a `List<ContentBlockParam>`, and that list holds both a `DocumentBlockParam` for the manual and a `TextBlockParam` for the instruction:

```csharp
new UserMessageParam
{
    Content = new List<ContentBlockParam>
    {
        new DocumentBlockParam { Source = new Base64PdfSource { Data = base64String } },
        new TextBlockParam { Text = "Summarize this PDF" },
    },
}
```

Here `base64String` is the manual encoded as base64. Add this message to the `Messages` of your `MessageCreateParams`, and change the text to ask any other question about the file.